The lead-finder skill's output template, in Anthropic's Small Business plugin, covers the case where a business owner says no to adding prospects to their CRM (customer relationship management system). It states: "If they decline, the XLSX is the deliverable. That is a complete outcome, not a partial one." The XLSX is the spreadsheet holding the full prospect list.